Rejoining a Claude Managed Agents session from Java involves a set of seen event ids and a map view of each event's raw JSON. Those two structures determine what the file imports. The set is declared as `new HashSet<String>()`, and the map view has the type `Optional<Map<String, JsonValue>>`. Code for this beta pattern in the Anthropic Java SDK therefore brings in one SDK class and three standard library types:

```java
import com.anthropic.core.JsonValue;
import java.util.HashSet;
import java.util.Map;
import java.util.Optional;
```